**How do I stream an upload or send a non-JSON payload through the low-level `client.post()` / `client.put()` methods in `anthropic` Python 1.x? I figured `body=` takes whatever I give it.**

It doesn't in 1.x. On `client.get`, `client.post`, `client.put`, `client.patch` and `client.delete`, the `anthropic` Python SDK 1.x always JSON-serialises `body=`, so raw `bytes` no longer work in that argument. Use `content=` for raw payloads, and also for iterators when you stream an upload.

```python
# 0.x
client.post("/v1/example", body=b"raw payload", cast_to=httpx.Response)

# 1.x
client.post("/v1/example", content=b"raw payload", cast_to=httpx2.Response)
```

The `cast_to` value changes as well, because 1.x moved its HTTP layer from `httpx` to the maintained fork `httpx2`. Keep `body=` for data that you want sent as JSON.